Kwame is building an internal form where teammates enter the bucket that a user profile should use with Claude on Google Cloud's Agent Platform. He is unsure which inputs to collect and whether the project field should be typed as an integer.

The Claude API's beta Google-managed data controls describe a bucket with a `BetaGoogleManagedBucketReference`, which has two fields. Both are strings. `bucket_name` holds the bucket's name in Cloud Storage. `project_number` holds the number of the Google Cloud project that contains the bucket, written in decimal. The form should ask for that number and send it in quotes, as in this made-up example:

```json
{"project_number": "123456789012", "bucket_name": "reports-eu"}
```

Kwame places the object under a region code such as `eu` in the `buckets` map of an enabled `storage` control, then posts it to `/v1/user_profiles/{user_profile_id}/providers/google/data_controls`.